**Questions and answers: getting at a run's workflow in Claude Managed Agents**

With dynamic workflows in Claude Managed Agents (beta, header `managed-agents-2026-04-01`), an agent writes a workflow and starts a run of it. The run proceeds in phases and hands work to threads, each a separate event stream with its own context.

*Which endpoint returns the workflow?*
None does. The API puts the workflow the agent wrote on no stream and behind no endpoint.

*Then how does a client learn what a run consists of?*
The `workflow_run.created` event carries the name and description of the run and of each phase. Names in it are cut to 64 characters, so a long phase name arrives shortened.

*Can I see the instructions a thread received?*
Yes, in two places. The thread's first input is an `agent.thread_message_received` event, found on that thread's own stream. If the workflow defined the agent that runs in the thread, its prompt is the `system` on the thread's `agent`.

*Is there any route to the full text?*
Ask the agent to print it. The request is a paid turn in the session, so whoever owns the session should approve it first. It is sent only when the work is finished and no run remains open.

*Does a progress display or a cost report need that text?*
No. Following a run, reporting its result and reporting its cost can all be done without the workflow. A client that tracks `workflow_run.created` and `workflow_run.status_ended` knows which runs are open and how each one ended.